An engineer joins a game studio and opens the service that generates quest dialogue with Claude. The code creates an `AnthropicBedrock` client, while a teammate's newer prototype uses `AnthropicBedrockMantle`. She wonders whether these are two names for one thing.

They are separate clients for separate integrations. `AnthropicBedrock` is the SDK client for the legacy Amazon Bedrock integration, known as `bedrock-runtime`. `AnthropicBedrockMantle` is the client for Claude in Amazon Bedrock. The dialogue service is on the legacy one.

That tells her what to check. The legacy `bedrock-runtime` integration offers both global and regional endpoints, so she should find out which kind the service calls. Some features are also not supported on it. Before adding a Claude feature to the dialogue service, she can consult the legacy Bedrock documentation on platform.claude.com, which lists unsupported features, model IDs and the client per language.